A merchant's own subdomain is the point of connection when that merchant links Claude to its e-commerce ERP to ask questions or get work done on orders, inventory, fulfillment, EDI and accounting. Every merchant uses the subdomain that is theirs. This arrangement applies to the Fulfil connector for Claude, as stated in Fulfil's Claude marketplace listing.